# The Code Modernization plugin, step by step

The Code Modernization plugin for Claude Code arranges its work as a numbered sequence. No step depends on running the rest, so a user can pause and review after any of them. In the commands, `<name>` is the user's short label for the system.

**Steps 0 and 1.** `modernize` captures what the user wants, and `modernize-preflight` checks that the environment is ready.

**Step 2.** `modernize-assess <name>` describes the system through its inventory, complexity, debt and security, and recommends a pattern. For many systems at once, `assess --portfolio <parent-dir>` surveys them and ranks them on one page.

**Step 3.** `modernize-map <name>` draws an interactive map of dependencies, data flow, entry points and business flows.

**Step 4.** `modernize-extract-rules <name>` turns the business rules into testable Given/When/Then cards. Each card carries `file:line` citations and is re-checked by a second agent.

**Step 4b.** In `modernize-review <name>`, a person confirms or corrects the rules that look wrong, and those answers feed the plan and the build. When the live pane is on, `/modernize-review-pane` offers the same review one card at a time.

**Step 5.** `modernize-brief <name> [target-stack]` writes the phased plan that a steering committee approves. Building waits for that approval.

**Step 6.** The build runs through `uplift`, `transform` or `reimagine`.

**Step 7.** `modernize-verify` produces the proof that new code behaves like old.

**Step 8.** `modernize-harden <name>` scans the legacy system for security problems and yields a reviewed patch, which the user applies personally.